**REVIEW.md (anthropic-sdk-csharp): behavior changes and partial fixes**

`REVIEW.md` in anthropics/anthropic-sdk-csharp, the official Anthropic SDK for C#, lists three Important findings about how a change is made. The first is a behavior change that still applies with the pull request's feature switched off. The second is a behavior change with no test that fails before it and passes after. The third is a fix made to one copy of logic that exists more than once.